# Three kinds of status in Zoom Meeting SDK local recording, compared

An app that records a Zoom meeting to disk with the Windows Meeting SDK deals with three separate sets of values. The descriptions below follow the local-recording guide in the partner-built Zoom plugin from Anthropic's knowledge-work-plugins repository.

| Type | What it describes | Values shown in the guide |
|---|---|---|
| `RecordingStatus` | The state of the recording | `Recording_Start`, `Recording_Stop`, `Recording_DiskFull`, `Recording_Pause`, `Recording_Connecting` |
| `RequestLocalRecordingStatus` | The outcome of a permission request | `LocalRecordingRequestStatus_Granted`, `LocalRecordingRequestStatus_Denied`, `LocalRecordingRequestStatus_Timeout`, `LocalRecordingRequestStatus_None` |
| `SDKError` from `StartRecording(startTime)` | The return value of the start call | `SDKERR_SUCCESS`, `SDKERR_NO_PERMISSION`, `SDKERR_WRONG_USAGE`, `SDKERR_SERVICE_FAILED`, `SDKERR_NO_RECORDING_IN_PROGRESS` |

`RecordingStatus` has five values. They mean that recording started, stopped, hit a disk full error, paused, or is connecting to the recording service. `Recording_DiskFull` deserves a watch of its own: a recording will stop if the disk is full, so the guide advises monitoring for that status.

`RequestLocalRecordingStatus` has four values and concerns permission. The request was approved, was denied or timed out, and `LocalRecordingRequestStatus_None` means there is no status.

`SDKError` is what `StartRecording(startTime)` returns, and the guide's error-handling example switches on it. `SDKERR_SUCCESS` means recording started, and `SDKERR_NO_PERMISSION` means the app lacks permission to record. With `SDKERR_WRONG_USAGE` the app cannot record now, possibly because the meeting has not started. `SDKERR_SERVICE_FAILED` indicates that the recording service failed, and `SDKERR_NO_RECORDING_IN_PROGRESS` is reported as no recording in progress. Any other value falls to a `default` case that prints the error.